A freelance developer has finished the HTML for a list that a bookstore's customers will click in chat, and holds it in a string called `pickerHtml`. What remains is making his MCP server hand that HTML out. The `build-mcp-app` skill of the `mcp-server-dev` plugin (anthropics/claude-plugins-official) does this with two imports from `@modelcontextprotocol/ext-apps/server`, the function `registerAppResource` and the constant `RESOURCE_MIME_TYPE`:

```typescript
import { registerAppResource, RESOURCE_MIME_TYPE } from "@modelcontextprotocol/ext-apps/server";

registerAppResource(server, "Picker", "ui://widgets/picker.html", {},
  async () => ({
    contents: [{ uri: "ui://widgets/picker.html", mimeType: RESOURCE_MIME_TYPE, text: pickerHtml }],
  }),
);
```

The arguments are the server, the name `"Picker"`, the resource URI, an empty object and an async handler. The handler returns a `contents` array whose entry repeats the URI, sets `mimeType` to `RESOURCE_MIME_TYPE` and carries the HTML in `text`. In the skill's example, `pickerHtml` already has the ext-apps bundle inserted at its placeholder.